Code that reads a page of Workspace members from the Claude API needs the members themselves and a way to reach neighboring pages. The beta List Workspace Members endpoint supplies both at the top level of its response. Members arrive as `BetaWorkspaceMember` objects in the `data` array. The first and last IDs of that array are given in `first_id` and `last_id`, and a boolean called `has_more` completes the set of four fields.